Managed settings are the mechanism an organization uses to pre-install Claude Code plugins for its users. They differ from a repository's project settings file, `.claude/settings.json`, which can enable a plugin for everyone who opens the repository but doesn't install it. With project settings alone, each person still has to install an externally sourced plugin, such as one from a GitHub repository or an npm package.